# Skills in Claude: packaging a way of working

A good result from Claude usually has two contributors. Claude supplies the capability, and the user supplies standards, a structure that suits the job, examples, and corrections. A skill is a package of that user contribution. It is written down once, and afterwards Claude recognizes a matching situation, loads the approach and applies it automatically in any chat. The user no longer repeats the same standards in every new conversation or reworks generic output until it fits.

Building a skill is mainly a matter of describing the work. Three things get named: the format the task requires, the tone that matches the user's voice, and an example of a good result. The skill then delivers all three to Claude together.

Recognition depends on the skill's name or purpose. Suppose a user has created a QBR skill for quarterly business reviews and later asks Claude for that presentation. Mentioning the related task is enough. Claude loads the skill, its thinking shows "Reading QBR skill", and the deck follows the user's brand guidelines and preferred structure from the first draft.

Skills vary widely in scope. Some hold simple formatting rules, while others are complete workflows that draw data from several sources, analyze it and produce reports. The point at which to create one is the same across that range: the user has worked out how the task should be done and wants Claude to follow that method consistently.

Skills are offered on the Free, Pro, Max, Ultra, Team and Enterprise plans. They run in Claude's sandboxed computing environment, so Code execution and file creation must be turned on.